# Giving one Claude Code subagent its own cache lifetime

Sometimes a single subagent should keep its prompt cache for a different length of time than the other requests outside the main conversation. From Claude Code v2.1.248, the subagent's own definition can carry that choice. One limit applies: asking for an hour this way does nothing whenever a Claude subscription is drawing on usage credits. A TTL chosen for the whole bucket by setting or environment variable also overrides it. The place to write it is the subagent's `experimental` frontmatter field, under `cacheTtl`.